**When Claude Code managed settings override Claude Desktop on 3P MCP keys**

An organization that uses both Claude Code managed settings and a third-party (3P) Claude Desktop deployment should expect the Claude Code managed settings to take priority in most cases over certain MCP server controls. Those controls are `strictPluginOnlyCustomization` (blocks users' and repositories' servers), `deniedPluginMcpServers` (remote servers plugins cannot connect) and `allowedPluginMcpServers` (remote servers plugins can connect). That precedence describes the usual case when one setting is absent, namely `parentSettingsBehavior: merge`.